**I work in bank risk. My impression is that the pyvar-market-risk skill in Claude's marketplace only does historical VaR and has nothing for Basel backtesting. Is that so?**

No on both counts. The `pyvar-market-risk` skill belongs to the Pyvar Market Risk plugin, and its listing on claude.com names three kinds of Value at Risk (VaR): historical, parametric and filtered. Basel backtesting, the checking of a risk model's forecasts against realized results, is listed too, with the traffic light approach named explicitly. According to the same listing, the skill also covers Expected Shortfall, stress tests, Greeks (price sensitivities) and P&L attribution (the breakdown of profit and loss by its causes).